**Picking an export format for macOS or Windows fleets**

The management tool that runs a fleet determines which file to generate when deploying Claude Desktop on 3P (third-party inference). Both choices below come from the **Export** menu in the in-app configuration window. A team managing Windows devices through Group Policy, Intune, or another Windows MDM (mobile device management) product uses the `.reg` policy file. A team managing Macs through Jamf or another macOS MDM uses the `.mobileconfig` profile.